**Q: The recommendation is under 60 characters for a command description, so a 70-character one fails the example validator, doesn't it?**

No. In the `validate-frontmatter.sh` example from the command-development skill's testing guide (plugin-dev plugin, Anthropic's claude-plugins-official repository), the threshold is 80 characters, and crossing it produces a warning rather than an error. The 60-character figure appears only as advice inside that warning:

```bash
if [ "$LENGTH" -gt 80 ]; then
  echo "WARNING: Description length $LENGTH (recommend < 60 chars)"
else
  echo "✓ Description length acceptable: $LENGTH chars"
fi
```

A 70-character `description` on a Claude Code slash command is reported as acceptable. One longer than 80 characters triggers the warning, and the script continues without exiting.